A business check is something that the Verification Portal, Anthropic's site for applying to programs, might ask of a government agency. This can arise when the agency uses Claude inside a vendor's product and applies from the vendor's link for zero data retention or Enterprise Frontier Safeguards (beta). The agency shouldn't begin the check right away. It should first ask its Anthropic account team or contact support.